Before signing off on a summary of a workplace investigation, a supervising attorney wants to check every statement against the record. An answer such as "the respondent denied it" is of little use to her unless she can find the entry it came from.

The `investigation-query` skill, in the Employment Counsel Plugin (employment-legal) of Anthropic's claude-for-legal repository, addresses this with a direct instruction to Claude: "Always cite log entry IDs in the answer." A log entry ID identifies a single entry in the investigation log.

She asks:

```
/employment-legal:investigation-query [matter name]
Where do the complainant's and respondent's accounts conflict?
```

Under the skill's instructions, the reply must cite the IDs of the entries it draws on. She can then look those entries up, which fits the plugin's rule that a lawyer reviews, verifies and decides.